**Hours cut to minutes, and more work finished**

Time saved with Claude did not send one university employee home early. Tasks that had taken him hours were finishing in minutes, and when asked whether he left work sooner as a result, he said no, he "got more work done." The employee was a budget planning officer at Syracuse University, and the exchange was reported in Anthropic's case study by Ryan Elstad, who asked the question as Senior Director and Architect of Syracuse's Data and AI team.